**The side agent behind "You should know"**

The side agent of Claude Code's "You should know" mod (off by default, v2.1.287 or later) rereads the conversation from time to time while Claude works through a longer task, looking for something you might have missed. It runs only while the mod is on. Technically it is a separate request to the same model the session uses, and it has no tools. It therefore can't read files, run commands, or change what Claude does.